Two bugs turn up in a guitar-practice companion during testing. A "tidy up this chat" button fails on a brand-new session. On older sessions it works, but the next message fails, because the developer kept the student's opening message at the top of the history.

The button uses on-demand compaction (Claude API beta, header `compact-2026-09-04`), which returns a `compaction` block holding a summary that takes the place of the messages it covers.

The first bug is a 400 `compaction_nothing_to_summarize`: `messages` has no `user` or `assistant` content, as with an empty list. The request needs at least one such message, so the button should wait until the chat has begun.

The second is a 400 `compaction_block_misplaced`: summarized messages are still in front of the block. Remove them, the opening message included, so that the block comes first in `messages`.